`kubectl get svc kubernetes -n default` with a JSONPath output helps diagnose IP validation failures for an MCP tunnel proxy on Claude Platform (research preview):

```bash
kubectl get svc kubernetes -n default -o jsonpath='{.spec.clusterIP}'
```

Some managed Kubernetes distributions allocate the Service CIDR outside RFC1918, while the proxy dials only RFC1918 addresses by default. If the command returns an address outside the private ranges, look up the cluster's Service CIDR and add it to `upstream.allowed_ips`. The list replaces the default, so include the private ranges other upstream MCP servers use.